Each month Lucía opens Claude and pastes the same long note: where the customer comments come from, how she wants them grouped and what the workbook should contain. When she forgets a paragraph, the report comes out differently from last month's.

A skill fits this situation. In Claude, a skill is a reusable bundle of instructions, templates and preferences made from a workflow that has been refined. Skills eliminate repeated explanations and ensure consistent outputs for regular tasks. Lucía can ask Claude to help build one:

```
Help me create a skill for analyzing user feedback. I want to capture
where I pull data from, my analysis methodology, and the output
structure I prefer, so I can reuse this process without
re-explaining it every time.
```

The skill then holds her data sources, method and preferred output structure.